**Decision guide: does Business Websites by Sitelas match your business?**

Three questions compare a business's needs with what the Claude marketplace listing for the Business Websites by Sitelas plugin claims.

**1. Is the business a local one?**
Local businesses are the plugin's stated audience. Among trades that work on homes and property, the listing names roofers, painters, plumbers, handymen, landscapers, electricians and HVAC (heating, ventilation and air conditioning). Movers and auto shops appear as well, along with gyms, spas and clinics. A local business of a kind not named still falls within the described audience, because the list closes with "other local businesses".

**2. Do you want to handle the website from Claude?**
According to the listing, the plugin lets a user both build a business website and run it from Claude. An owner who wants to set up a site and then keep managing it in Claude is asking for what the listing describes.

**3. Are your tasks among the listed features?**

| What you need | What the listing names |
|---|---|
| A form on the site for quotes | Quote forms |
| Help answering a new enquiry | Replies drafted in Claude |
| A way to change what you charge or offer | Price and service updates by chat |
| A web address that belongs to the business | "your own domain" |

Take a painter who wants a quote form, expects to revise prices, and would like draft answers to incoming enquiries. Painters are a named audience for Business Websites by Sitelas, and each of those three needs corresponds to a feature in its listing. The listing's word for the enquiry replies is "drafted".